Claude Code contribution metrics track pull requests, and Anthropic stated a caveat about that measure when it launched them on January 29, 2026. In Anthropic's words, "pull requests alone are an incomplete measure of developer velocity." The company added that it has found them to be a close proxy for what engineering teams care about: shipping features, fixing bugs and delighting users faster.